Most of the values in Claude's SAML single sign-on (SSO) setup with Microsoft Entra ID are copied from Claude into Entra, but one item travels the other way. After entering the Entity ID, Reply URL and Sign-on URL and checking the email claim, the admin downloads a file from Entra and uploads it when the WorkOS setup flow in Claude's Identity and access settings asks for it. That file is the **Federation Metadata XML**.